Engineering knowledge that a team owns and that has been verified, made available in Claude Code, is the stated purpose of a Claude marketplace plugin called Docsworth. That description comes from the plugin's own marketplace entry, which pairs the promise of verified, team-owned knowledge with two components: a server built on MCP that limits its citations to in-SLA canonical pages, and skills that handle runbooks via PRs (pull requests).